Someone working in the Medidata platform may need to learn how a product works and then fit the answer to their organization's internal policies and documents. Claude supports this by drawing on Medidata's Knowledge Hub, which holds product documentation and FAQs. The service that supplies this access is called Platform Help, and it is part of the Medidata connector in Claude. It is open to every Medidata platform user.